**Are the newer Claude models on Bedrock restricted to selected customers?**

*I remember hearing that you need special approval for models like Claude Fable 5.1 on Amazon Bedrock. We're a small shop.*

Claude Fable 5.1 is open to all Amazon Bedrock customers. So are Claude Fable 5, Claude Opus 4.8, Claude Opus 4.7, Claude Sonnet 5 and Claude Haiku 4.5.

Amazon Bedrock does set access criteria for each Claude model individually, so a model outside those six may differ. Its criteria appear on the Amazon Bedrock model access page in the AWS console. Before calling Claude in Amazon Bedrock, make sure that your AWS account has model access enabled for the models you plan to use.